**Should the connection attempt end when Claude's sign-in comes back denied?**

*Hi all! We're adding sign-up from our Claude connector. When our request to `auth.claude.com` returns `access_denied`, we currently throw everything away and show a dead-end message. Is there something friendlier?*

There is. Hold on to the authorization request that Claude sent your server, and show your login page with a way to cancel. The person can then log in another way.

If they choose to cancel, end the flow by redirecting to the `redirect_uri` from Claude's request, with Claude's `state` and `error=access_denied`. Signing in with Claude is a beta service, so endpoints, parameters, and behavior can change.